The International Rescue Committee (IRC) treated its Burkina Faso pilot of Claude as an experiment with four questions. Could Claude efficiently generate high-quality visualizations of inconsistently formatted data taken from tally sheets? Would people trust the visualizations? Could they use them at sites with low or poor connectivity? Would staff bring them into decision-making around programs? Kristy Crabtree, the IRC's global lead of technology for programs, told Anthropic that the team wasn't sure how any of these would turn out, yet saw really positive results, some unexpected, even in the early weeks.